To make a fitness app's complaint classifier cheaper, a developer deleted every reasoning-related line from the request and assumed the model would now answer directly. Output token counts remain higher than the short visible replies suggest.

Sending a Claude Sonnet 5 request with no thinking setting leaves thinking at the model's default. It does not turn thinking off. Thinking is the reasoning that the model does in addition to its final answer. In Anthropic's August 2026 answer-format test, a 20-issue triage job on Claude Sonnet 5 with no thinking setting in the request, about half of the responses included thinking, and those tokens counted as output tokens.

The developer should budget from the output token counts in the responses' usage fields instead of the visible reply length, and treat an omitted setting as a choice of the default.